Ask Claude has a wider reach for tenant administrators in Claude for Government. For any of their organizations, Claude can read the same data it reads for a single open organization, such as members, seats and limits. It can read usage totals across those organizations, deactivated ones included. It can also read summaries of the tenant's **Identity and access**, **Seats**, **Billing**, **Readiness**, and **Admins** pages, and those summaries include the names of billing accounts. Usage and credit reports are withheld while the **Organization Analytics connector** setting is off and locked at the tenant level.